# The life of a Zoom RTMS session, stage by stage

Zoom RTMS, which streams media from server to client, reports progress through two state enums and explains endings with a third. All three appear in the RTMS data types reference of the Zoom plugin in `anthropics/knowledge-work-plugins`.

**Before anything runs.** Both `RTMS_SESSION_STATE` and `RTMS_STREAM_STATE` default to 0 `INACTIVE`.

**Starting.** The session has 1 `INITIALIZE` and 2 `STARTED`. The stream's working state is 1 `ACTIVE`, meaning it is streaming.

**Pauses and trouble.** A session uses 3 `PAUSED` and 4 `RESUMED`, while a stream uses 5 `PAUSED` and 6 `RESUMED`. Only the stream enum has 2 `INTERRUPTED`, a connection problem.

**Ending.** The session's final value is 5 `STOPPED`. The stream has 3 `TERMINATING` and 4 `TERMINATED`.

**Why it ended.** `RTMS_STOP_REASON` runs from 0 `UNDEFINED` to 26, and its named reasons carry the prefix `STOP_BC_`. Several describe people or app settings ending the stream: the host stopped it (1 `STOP_BC_HOST_TRIGGERED`), the user stopped it (2 `STOP_BC_USER_TRIGGERED`), the user left (3 `STOP_BC_USER_LEFT`) or was ejected by the host (4 `STOP_BC_USER_EJECTED`), the host disabled the app (5 `STOP_BC_HOST_DISABLED_APP`), the meeting ended (6 `STOP_BC_MEETING_ENDED`), the stream was canceled (7 `STOP_BC_STREAM_CANCELED`), all apps were disabled (9 `STOP_BC_ALL_APPS_DISABLED`), the receiver asked to close (20 `STOP_BC_RECEIVER_REQUEST_CLOSE`), or an admin disabled the app (23 `STOP_BC_ADMIN_DISABLED_APP`).

**After a revocation.** Reason 8, `STOP_BC_STREAM_REVOKED`, comes with an instruction in the reference: "Stream revoked (delete assets!)".